Linking used to work on a language-school scheduling app. After someone tidied up the team's Claude workspaces last week, schools still approve in the browser, but the back end's final call to `auth.claude.com` now returns `unauthorized_client`.

That final call is the code exchange in Linked billing on Claude Platform (beta), the feature that bills Claude API requests to a customer's own Claude organization. This error usually points at the app's setup:

- the app has no operator service account, the identity that the back end sends billed requests as
- the app has no default workspace
- the workspace is archived

An app set up for Linked billing needs client authentication, an operator service account and a default workspace. Given the cleanup, the developer should first check whether the workspace was archived. A wrong redirect URI or PKCE verifier returns a different error, `invalid_grant`.